Late on a Friday, a company's litigation head wants a timeline for a dispute that arrived that morning and has not been logged. In `--matter` mode, the `/chronology` skill from Anthropic's claude-for-legal repository tells Claude to refuse. The skill describes its conflicts gate as unbypassable. Before building anything, Claude must look for the matter slug, the matter's identifier, in:

```
~/.claude/plugins/config/claude-for-legal/litigation-legal/matters/_log.yaml
```

When the slug is absent, Claude is told to send him to `/litigation-legal:matter-intake`. The scripted refusal ends: "I won't build a chronology on a matter that hasn't been intaken — the conflicts check is the gate."

The reason is that intake both runs the conflicts check and writes the `_log.yaml` row that the chronology skill reads. He runs intake first and then asks for the chronology.